**InstructionsLoaded**

InstructionsLoaded is a Claude Code hook event that fires when a CLAUDE.md file or a rule file loads. It is one of around 30 events on which Claude Code can run a hook, meaning deterministic code tied to a fixed point in a session. A hook on InstructionsLoaded is handy for auditing what actually made it into context.